A video-production tool renders thumbnails through a slow queue, and editors approve uploads when they get around to it. Some finished renders are rejected on return, and some approved uploads never happen despite a success response.

Both symptoms fit a dynamic workflow run in Claude Managed Agents (beta), where the agent spreads work over threads. Once the run finishes with a thread, or the run ends, any call from that thread still waiting on your client is void. The server writes no result for it and can refuse a later tool result with a 400. A tool confirmation sent too late returns 200, which doesn't mean the tool ran, so don't mark the upload done from that status.

An interrupt is different: the call might still be waiting. Answer it, deny the confirmation, or cancel an allowed custom tool call with `is_error` set to `true` and a reason in `content`.